**Memo to department leads: inputs needed for our EFS application**

To: Legal, Finance, Cloud Administration, Product, Security

We are applying on Claude Platform for Enterprise Frontier Safeguards (EFS), a beta program that only companies approved by Anthropic can turn on. The application goes through Anthropic's Verification Portal, and most of its answers sit with your teams, which is why this request comes early.

**Legal.** Send our legal name and addresses, the country, number and date of our registration, and the name of our majority owner. Attach any record of ownership.

**Finance.** One figure is the minimum: revenue, valuation, funding raised or number of employees. It has to be publicly available, and we must give its source, so an unpublished internal number won't do.

**Cloud Administration.** List the IDs of everything else that uses Claude: our other Claude organizations, AWS accounts, Google Cloud projects and Azure subscriptions. For Google Cloud, supply project numbers.

**Product.** Answer two questions. Do people outside the company use a product that we built on Claude? Can those people prompt the model? Add a link to the product and a short description.

**Security.** Name a contact who is reachable 24/7. Because we apply on Claude Platform, that contact has to be on our email domain, so an address at an outside firm's domain can't be used.

My own part is identity. I haven't verified mine in the portal yet, so I will provide a government ID and a selfie. An applicant who has already completed identity verification in the portal doesn't need to collect those two items.